During tech week, a stage manager moved three lighting cues in the show's cue sheet. Minutes later the theater's agent saved its own revision, based on the copy it had read that morning, and her changes vanished.

The agent runs on the Claude API and writes files through a bash tool. Bash can't enforce the invariant the theater needs, which is that no write lands on a file modified since Claude last read it.

A dedicated `edit` tool can. This is a staleness check: the harness, the developer's code that executes Claude's tool calls, rejects the write if the file changed after Claude's last read. The developer routes cue-sheet changes through `edit`, and a revision built on the morning's copy is refused instead of replacing the stage manager's work.